**If the Messages API rejects my request over an async tools problem, has Claude already started working on it? I'm trying to figure out where in the pipeline these failures happen.**

Claude hasn't seen the request. The Claude Messages API errors that are specific to async tools, such as `a request with a running or late result needs an entry for the wait tool` and `must leave the wait tool available after its last message`, are 400 responses of type `invalid_request_error`. The API returns them before it calls Claude, so look for the fault in what you sent, such as `tools` or `messages`.

Two cases look different. On a message thread, a request that sends a result can also get a 404 `thread_not_found`. In batch processing, which doesn't support async tools, the request ends with an `errored` result.